**Anthropic SDK OpenTelemetry: supported model IDs by family**

OpenTelemetry tracing, the stable Anthropic SDK feature that emits spans for requests and tool runner tool uses, supports twenty models:

- Fable: `claude-fable-5-2`, `claude-fable-5-1`, `claude-fable-5`
- Mythos: `claude-mythos-5-2`, `claude-mythos-5-1`, `claude-mythos-5`, `claude-mythos-preview`
- Opus: `claude-opus-5-6`, `claude-opus-5-5`, `claude-opus-5`, `claude-opus-4-8`, `claude-opus-4-7`, `claude-opus-4-6`, `claude-opus-4-5-20251101`
- Sonnet: `claude-sonnet-5-6`, `claude-sonnet-5-5`, `claude-sonnet-5`, `claude-sonnet-4-6`
- Haiku: `claude-haiku-5-5`, `claude-haiku-4-5-20251001`